An events planner asked Claude in Slack to draft a conference agenda. An hour later he wants the keynote moved, so he posts a brand-new message in the channel and begins re-explaining the venue, the speakers and the timing.

That retyping is avoidable. In Claude Tag, which is Claude working in Slack, each thread runs its own session, and that session carries the whole conversation into every reply. The original agenda thread is where Claude already has the context, so follow-ups on the same task belong there. A short reply in that thread is enough:

```text
@Claude move the keynote to after lunch and adjust the other slots.
```

This applies to follow-ups on the same task. When he later needs something different, such as a catering comparison, that new task gets a new thread.